A farming cooperative's crop-rotation planner started life as a prototype that called Anthropic directly. Its agent reworks each field plan until a checklist of agronomy rules is satisfied. Now the cooperative's IT group has standardized on Google Cloud, and the developer fears she must rebuild the self-correcting behavior by hand.

That behavior comes from outcomes in Claude Managed Agents, where a session receives a target and a rubric, and a grader feeds results back to the agent for revision. Outcomes are offered on three platforms: the Claude API, Claude Platform on AWS, and Claude Models on Google Cloud (Anthropic managed). The third covers her case, provided the cooperative uses that Anthropic-managed offering. The status is beta on all three, so moving from the Claude API to Google Cloud or AWS does not take the feature out of beta. The required beta header is `managed-agents-2026-04-01`.